**Why `~/.claude/` comes back after deletion**

If the Claude Code configuration directory reappears after being deleted, check for another installed component that uses it. Three of them write to `~/.claude/` and rebuild it on their next run: the Desktop app, the JetBrains plugin, and the VS Code extension. Anyone removing Claude Code completely should uninstall each of these before touching the configuration files. Keep in mind that removing those files takes session history, MCP server configurations, allowed tools, and every setting with it.